A community college instructor is preparing lab computers for an evening 3D modeling class. She wants students to ask questions about the software's scripting interface in plain English through Claude, and she needs to know whether clicking the add button is the only setup involved.

It is not. The Blender plugin in the Claude marketplace (claude.com/marketplace/plugins/blender), described as a natural language interface with Blender's Python API and documentation, has a prerequisite. Its listing states: "An add-on is required to use the MCP Server." The "Add to Claude" link on the page does not remove that requirement, since Blender MCP's server cannot be used without the add-on.

For the steps, the listing sends users to these instructions:

https://lab.blender.org/mcp-server/#addon

The instructor should follow that page to set up the add-on before expecting the Blender MCP Server to work for her class.